Opus 4.8 and Haiku 5.5 each stand alone in the model lists for the browser and computer use SDK toolsets, the beta Python and TypeScript classes that let Claude use a browser or desktop. Claude Opus 4.8 is the single Claude 4 series model listed, and Claude Haiku 5.5 is the single Haiku model listed. Both are present on every supporting platform: the Claude API, both Google Cloud offerings, Amazon Bedrock, Claude Platform on AWS and both Microsoft Foundry hosting forms.